Having seen refusals clean themselves up, the developer of a Python meal-kit ordering agent assumes malformed replies are discarded too. The agent uses the SDK thread helper for message threads, the Claude API beta (header `message-threads-2026-08-12`) that stores conversations on the server.

The two cases differ. After `stop_reason: "refusal"`, the helper doesn't keep the refused turn, and its next turn starts a new thread.

Output that doesn't match the schema needs manual work. On models later than Claude 5.5, such a response can stop with `schema_enforcement_failed`, and the helper can keep it. Run none of its tool calls and don't continue the thread. Inspect the helper's params: if they end with that `assistant` message, remove it from `messages`, so that the conversation ends with your last message, and then create the new thread.